Four areas get an impact rating in a change request drafted with Anthropic's Operations plugin:

```markdown
| Area | Impact | Details |
|---|---|---|
| Users | [High/Med/Low/None] | [Who is affected and how] |
| Systems | [High/Med/Low/None] | [What systems are affected] |
| Processes | [High/Med/Low/None] | [What workflows change] |
| Cost | [High/Med/Low/None] | [Budget impact] |
```

That is the Impact Analysis table of the `/change-request` skill. Each risk is separately scored H, M or L for likelihood and impact and given a mitigation under Risk Assessment, and the reason for the change (cost savings, compliance, efficiency, risk reduction) goes under Business Justification.